**Q: I edited my `append` text, resumed the session in the Claude Agent SDK, and Claude still follows the old instructions. Isn't the system prompt rebuilt on every call?**

Not by default. Claude Code records the system prompt on a session's first request and reuses that record until the session is compacted. A different `append` or custom prompt passed when you return with `resume` or `continue` isn't seen on the next turn. It takes effect after that compaction, or in a new session.

Recording by default requires Claude Code v2.1.265 or later. Before v2.1.268, sessions that don't fetch feature flags rebuilt the prompt on every request. Bare mode outside cloud sessions leaves recording off unless you set `snapshot: true`. While iterating on wording, `snapshot` set to false turns recording off; keep it on in production.